**Managed policies feel too broad for us. What's the smallest custom policy for synchronous Claude calls against one workspace on Claude Platform on AWS?**

Allow five actions on that workspace's ARN:

```json
{
  "Version": "2012-10-17",
  "Statement": [
    {
      "Effect": "Allow",
      "Action": [
        "aws-external-anthropic:CreateInference",
        "aws-external-anthropic:CountTokens",
        "aws-external-anthropic:GetModel",
        "aws-external-anthropic:ListModels",
        "aws-external-anthropic:GetWorkspace"
      ],
      "Resource": "arn:aws:aws-external-anthropic:us-west-2:123456789012:workspace/wrkspc_01AbCdEf23GhIj"
    }
  ]
}
```

Swap in your own region, account ID and `wrkspc_...` workspace ID. These actions cover sending messages, counting tokens, and looking up models and the workspace, with no batch actions.

The policy assumes requests are authenticated with AWS SigV4. A principal that uses an API key needs a separate `Allow` statement for `aws-external-anthropic:CallWithBearerToken` with `Resource: "*"`.